"Local mode," as the term is used for the HIPAA configuration in Claude Enterprise, means a session that runs on a member's own computer in one of three places. These are Claude Code in the terminal, Claude Code in the Code tab of Claude Desktop, and Cowork in Claude Desktop. The HIPAA configuration is the organization setting that brings these sessions under the organization's Business Associate Agreement (BAA) with Anthropic.